`granular-scopes.md`, a reference file in the oauth skill of the Zoom plugin for Claude, maps Zoom API endpoints to the granular OAuth scopes they use. Its full path in the anthropics/knowledge-work-plugins repository is `partner-built/zoom-plugin/skills/oauth/references/granular-scopes.md`. For the Zoom Commerce Platform, Product Catalog, Quote and Subscription endpoints, it lists only scopes that end in `:admin`. They follow one pattern, with either `read` or `write` as the action:

```
zoom_commerce:<read|write>:<resource>:admin
```